**Q: My app never uses virtual backgrounds or screen sharing, so I figured I could strip those modules out of the Zoom SDK. That works, right?**

It doesn't. According to the SDK Size Optimization guide in the Zoom plugin of Anthropic's knowledge-work-plugins repository, Zoom does not offer modular SDK downloads or feature exclusion. All features are compiled together, so the virtual background module, the screen sharing module and any other bundled feature cannot be removed. The guide quotes an August 2024 Zoom Developer Forum post stating that there were "no new updates regarding reducing size of SDK". The methods it does recommend work on CPU architectures instead: ABI filtering and Android App Bundles on Android, and App Thinning on iOS.